To compare Claude Opus 5.5, Claude Opus 5.6, Claude Mythos 5.2 and Claude Fable 5.2 at fast speed using Messages API calls on a single platform, there is exactly one place to go. Claude Models on Google Cloud (Google managed) falls short, because its fast mode list omits Claude Opus 5.5. Fast mode, the faster inference configuration, is available for the complete group of four only on Claude Models on Google Cloud (Anthropic managed).